**Q: When Claude's hosted browser visits my site, where can I find the IP addresses that it uses? I assumed they'd be a fixed list I could copy once.**

Claude's hosted browser has its own published list. Look at https://claude.com/.well-known/sail and read the addresses under the `Claude-Agent` entry. Those are the addresses the browser uses.

Copying them once isn't reliable, because the `Claude-Agent` addresses can change over time. If you base a rule on them, check the list again to keep your copy current. Anthropic's support site has an article on how Anthropic-hosted browsers identify themselves when browsing the web on a user's behalf, which gives more detail.